**Q: How much financial detail will my reps get from the S&P Global Sales/BD tear sheet? A few of them like to dig into the numbers.**

Only a little, by design. The Financial Snapshot in the S&P Global plugin's Sales/BD tear sheet is one compact table with at most three rows: revenue, gross margin % and employees. Its columns show the prior fiscal year, the latest fiscal year and the year-over-year change. The goal is to tell a rep how big the company is, whether it is growing and whether it is healthy. EBITDA, enterprise value (EV) multiples, the balance sheet and net income are excluded, and reps who need deeper financials can request the equity research version. For private companies, the table may hold only revenue and employees.